`memver_`, `mem_` and `memstore_` mark three different objects in Claude Managed Agents memory, a public beta feature, and each has its own scope. An ID starting with `memver_` is a memory version, an immutable snapshot scoped to one memory. An ID starting with `mem_` is a memory, a single text file scoped to one store. An ID starting with `memstore_` is a memory store, scoped to the workspace, and it is the object attached to sessions via `resources[]`.